**Paying for the same instructions on every call**

Renée's hotel concierge bot sends an identical long system prompt and tool list with each Claude API request, across hundreds of separate guest conversations. Today's date is pasted at the top.

Prompt caching fits. She should start with automatic caching, which amortizes the prefix only within one conversation. Because many independent conversations share her prefix, she should add an explicit breakpoint, a marker ending the cached static part; it also helps when prefix layers change at different rates. In a Python request:

```python
"system": [{
    "type": "text",
    "text": SYSTEM_PROMPT,  # static text only
    "cache_control": {"type": "ephemeral"},
}],
```

If calls are more than five minutes apart, as on quiet nights, the 1-hour TTL (cache lifetime) is the one to use. Dynamic content must not sit above the breakpoint, so the date moves into the newest user turn.